**Review of failure classes at the end of Phase 1**

The `oncall-setup` skill in Anthropic's oncall-kit closes Phase 1 (Mine) by having Claude post, after the gate header, a summary table laid out as class → incident count → confidence, along with the draft files. A class is a cluster of past incidents named by symptom. The drafts are reviewable markdown, and the human is asked to correct, delete or confirm each class. Low-confidence rows keep their mark after the gate; only repeated confirmation in production removes it.